**Connecting to a local MCP server process from Kotlin**

Talking to a Model Context Protocol (MCP) server that runs locally over stdio, meaning standard input and output, takes three steps with the MCP Kotlin SDK. Launch the server from its command list with `ProcessBuilder`. Turn the process's input stream into a buffered source and its output stream into a buffered sink. Then call `connect` on `mcp`, the `Client` instance. The object that wraps the two streams and is handed to `connect` is a `StdioClientTransport`.

```kotlin
val process = ProcessBuilder(command).start()
val transport = StdioClientTransport(
    input = process.inputStream.asSource().buffered(),
    output = process.outputStream.asSink().buffered(),
)
mcp.connect(transport)
```